A code review tool sends Claude the same long instructions on every call at fast speed and benefits from prompt caching. One call is rate limited, the tool retries without `speed: "fast"`, and that retry misses the cache. Nothing in the prompt changed. The cause is the change of speed: requests in Claude fast mode and requests at standard speed keep no cached prefixes in common.